`client.join()` in Zoom Meeting SDK Web Component View is Promise-based, so its failures are handled by awaiting it inside a try/catch block. The caught error carries two useful fields. `error.reason` contains the error code, and `error.message` contains the description. The Zoom plugin's Component View skill marks both with comments in its error-handling example.

```javascript
try {
  await client.join({
    // ... options
  });
} catch (error) {
  // error.reason contains error code
  // error.message contains description
  console.error('Join failed:', error.message);
}
```